Claude Data is a named kind of Claude artifact that is available on paid plans. It is best for a dashboard of charts and numbers drawn from a person's data, and it is aimed at quick, exploratory questions. Someone who wants such a dashboard can specify Claude Data in the request, or describe the work and let Claude pick the kind of artifact that fits.